**No exception raised, marketplace still broken**

A script that treats "the call returned" as "the content is fine" will wave broken plugin marketplaces through. In the Claude Enterprise Plugins API, a faulty marketplace, and even a source that could not be read, leaves the validation request successful; the trouble is described in the response body rather than as an HTTP error. The field that exposes it is `valid`, which both `validate_archive` and `validate_repository` return. With the Python SDK:

```python
import anthropic

client = anthropic.Anthropic()

with open("marketplace.zip", "rb") as archive:
    report = client.organization.plugin_marketplaces.validate_archive(archive=archive)

print("passed" if report.valid else "failed")
```